**Questions and answers on the Zoom plugin's Contact Center iOS examples**

These answers describe the Swift patterns for the Zoom Contact Center iOS SDK in the partner-built Zoom plugin, which is kept in Anthropic's knowledge-work-plugins repository.

*What does context setup involve?* A `ZoomCCContext()` is created and three properties are filled in: `cacheFolder`, `userName` and `domainType`. The example's domain type is `.US01`. The line `ZoomCCInterface.sharedInstance().context = context` then attaches the object to the SDK's shared instance.

*Which directory does the example use for the cache?* It uses the app's documents directory:

```swift
context.cacheFolder = NSSearchPathForDirectoriesInDomains(.documentDirectory, .userDomainMask, true).first!
```

*Which channels log in?* Only chat does. Its pattern calls `login()` straight after `chat.initialize(with: item)`, inside the `status == .initial` check, where `item` is the `ZoomCCItem` configuring the channel. Neither the video nor the scheduled callback pattern has that call.

*How does a service's interface reach the screen?* All three services offer `fetchUI { vc in ... }`. Because `vc` is an optional view controller, the closure contains `if let vc { self.navigationController?.pushViewController(vc, animated: true) }`.

*How is a video session rejoined?* The rejoin pattern implements the method that receives an opened URL and delegates the work to the root view controller:

```swift
func application(_ app: UIApplication, open url: URL, options: [UIApplication.OpenURLOptionsKey: Any] = [:]) -> Bool {
    return rootVC.handleRejoinVideoOpenURL(url)
}
```

The `Bool` that `rootVC.handleRejoinVideoOpenURL(url)` produces becomes the method's return value.